**Q: claude-agent-sdk-python wants Claude-calling jobs on a firewall runner, but `test-e2e` also runs on macOS and Windows. How does that work?**

The `test-e2e` job in `test.yml` is a listed exception, recorded with its reason in an exemption table in `.github/scripts/check_workflow_hardening.py`. For Linux, its matrix uses `ubuntu-24.04-firewall`, the GitHub-hosted runner that filters outbound network traffic. GitHub offers no such runner for macOS or Windows, so on those systems the tests run through two scripts:

- `.github/scripts/run-e2e-firewalled-macos.sh`
- `.github/scripts/run-e2e-firewalled-windows.ps1`

These run the tests as a separate non-administrator user whose outbound traffic the OS firewall limits to the Claude API. The CLAUDE.md file of anthropics/claude-agent-sdk-python says to keep running them that way.